Limiting which domains an agent's web search and web fetch can reach in Claude Managed Agents is handled by a pair of settings, one for permitting and one for blocking. Their names are `allowed_domains` and `blocked_domains`, and each comes with rules and validation errors. A developer working out the web restrictions of a session should also account for the organization's Console web settings and for `allowed_hosts`, since both apply within a session.